**Following a long analysis while away from your desk**

A researcher who leaves a long Claude Science job running on a connected machine can ask about its progress from a phone. Two conditions apply, depending on how the machine is connected. Over SSH, the computer has to stay awake and keep the Claude desktop app open. With remote control, the machine must remain connected; Linux users say yes when setup offers to keep it running. The check happens in the Claude mobile app, in the chat where the job began, and the app may ask for identity confirmation or a fresh sign-in.